**The date-versioned `type` in a Claude API tool entry**

A date-versioned `type` is how an entry in the `tools` parameter declares an Anthropic-schema client tool. The bash tool and the text editor tool are two examples of this kind. Which fields an entry accepts depends on the particular tool, so the fields for bash should be looked up separately from those for the text editor. User-defined tools are declared another way, with a `name`, a `description` and an `input_schema`.